Nine operations crowd the tool list of an internal developer portal's agent on `claude-opus-5-6`. Three handle pull requests, and two others, `lookup` and `load`, give no hint that one reaches the database and the other reaches file storage.

Claude Managed Agents (beta, header `managed-agents-2026-04-01`) calls such user-defined operations custom tools, and two practices reduce ambiguity when Claude selects among them. First, merge related operations: `create_pr`, `review_pr` and `merge_pr` become a single tool with an `action` parameter. Fewer, more capable tools are easier for Claude to navigate.

```json
"input_schema": {
  "type": "object",
  "properties": {
    "action": {"type": "string", "description": "create, review or merge"}
  },
  "required": ["action"]
}
```

Second, when tools span several services or resources, prefix each name with the resource. The two vague names become `db_query` and `storage_read`, which keeps selection unambiguous as the library grows.